**Decision guide: which Google Cloud offering of Claude is this project using?**

A developer who says "we use Claude Models on Google Cloud" has not yet said which platform is involved. That name spans two products: Claude Models on Google Cloud (Anthropic managed), which Anthropic operates, and Claude Models on Google Cloud (Google managed), which is Claude on Google-operated Vertex AI, part of Google Cloud's Agent Platform. Vertex AI has separate endpoints, its own request format and its own feature set, so the answer changes what code is correct. Three checks can settle it.

**1. Read the SDK client's name.** A name containing `GoogleCloud` points to the Anthropic-managed offering, as in Python's `AnthropicGoogleCloud`. In Go, look for lowercase `googlecloud`. A name containing `Vertex`, such as `AnthropicVertex`, or `vertex` in Go, points to Vertex AI.

**2. Read the host in request URLs.** Traffic to `claude.googleapis.com` belongs to the Anthropic-managed offering. Any host with `aiplatform` in it, for example `aiplatform.googleapis.com`, belongs to Vertex AI.

**3. Read the IAM roles.** IAM is Google Cloud's access control system. The roles `roles/claude.admin`, `roles/claude.user` and `roles/claude.viewer` are those of the Anthropic-managed offering. Claude on Vertex AI is governed by Google's own Vertex AI roles instead.

| Evidence | Anthropic managed | Vertex AI |
|---|---|---|
| Client name | contains `GoogleCloud` | contains `Vertex` |
| Host | `claude.googleapis.com` | contains `aiplatform` |
| Roles | `roles/claude.admin`, `roles/claude.user`, `roles/claude.viewer` | Google's Vertex AI roles |

If no code, URL or role is available and the developer has said only "Google Cloud" or the name without its parenthetical, ask which of the two they use.